Every three to six months is how often Anthropic says teams should expect to do a meaningful review of their Claude Code configuration, with an extra one when performance seems to plateau after major model releases. The reason, given in its May 14, 2026 article on large codebases, is that workarounds for weaknesses in model reasoning or Claude Code tooling turn into overhead when those weaknesses disappear. Native Perforce mode in Claude Code, for instance, made redundant a hook that had intercepted file writes to enforce `p4 edit`. Skills built as compensation age the same way as such hooks.